**Decision guide: which Claude Code settings file should hold a hook?**

Hooks, the commands Claude Code runs automatically on session events, are defined in JSON settings files at three levels. The choice depends on who should get the hook and where it should apply.

*Should the whole team have it?* Use the project level, `.claude/settings.json`, inside the repository. Hooks there can be shared with teammates. One candidate is a UserPromptSubmit hook, which fires when a prompt is submitted and before Claude processes it, and whose stdout is added to Claude's context with the prompt:

```json
{
  "hooks": {
    "UserPromptSubmit": [
      {
        "hooks": [
          {
            "type": "command",
            "command": "cat ./current-sprint-context.md"
          }
        ]
      }
    ]
  }
}
```

*Should it follow one developer everywhere?* Use the user level, `~/.claude/settings.json`. Hooks in that file apply across all of that user's projects.

*Is it personal configuration for a single project that shouldn't be committed?* Use the local project level, `.claude/settings.local.json`.

*Does an organization need control?* Enterprise-managed policy settings are also available for that purpose.

*Which level wins between project and user?* Project-level settings take precedence over user-level settings.

These files carry more than hooks. Granular permissions for Claude's actions are set in the same place, again at the project, user or local level. A developer can explicitly allow Claude to read all files in a directory, which removes the need to approve each read, or can block any modification of sensitive files.